A student inheriting a clinic case first sees a header naming the case ID, practice area, outgoing and incoming students, supervising attorney and client. The memo then runs through these headings:

```
Where we are
Pending deadlines
What's been done
What's open
Client relationship
Documents drafted / filed
Communications history summary
Professor's flags for incoming student
First-week priorities for incoming student
```

At the bottom are the preparer, the date and the reviewing attorney, the last only if the supervision model calls for one. This layout is the handoff memo template of the `/semester-handoff` skill in Anthropic's legal-clinic plugin.